A food-truck ordering app writes daily specials with Claude on Amazon Bedrock, and its developer maintains a helper that parses the AWS credentials file by hand. Anthropic's `AnthropicBedrock` client makes the helper unnecessary. With no keys passed, it relies on the default AWS credential providers, such as `~/.aws/credentials` or the `AWS_ACCESS_KEY_ID` and `AWS_SECRET_ACCESS_KEY` environment variables.

The other route is handing keys to the constructor. Python names them `aws_access_key` and `aws_secret_key`, and temporary credentials add `aws_session_token`:

```python
from anthropic import AnthropicBedrock

client = AnthropicBedrock(
    aws_access_key="<access key>",
    aws_secret_key="<secret key>",
    aws_session_token="<session_token>",
    aws_region="us-west-2",
)
```

The TypeScript client from `@anthropic-ai/bedrock-sdk` offers the same two routes with camel-case options: `awsAccessKey`, `awsSecretKey` and, for temporary credentials, `awsSessionToken`.